**Revoked the key, yet a stream is still open**

An event stream can outlive the leaked key or worker token that opened it. On self-hosted Claude Managed Agents such streams can stay open until the servers are restarted, and that restart wipes a server running without a database. This comes up in the last step of stopping a sandbox by hand, where every credential within the sandbox's reach is revoked and replaced. A polling worker's environment key is a typical case. The server API key matters because code holding it can unpause agents.